Moving Code sessions, attached files, memory, and project files from one device to another in Claude Desktop on third-party (3P) calls for exporting the data on the old device. Copying a folder across doesn't accomplish the same thing. A copy of only the application-data directory yields none of the old device's Code sessions, and any added folder contributes nothing beyond sessions, their output files, and project names. Those limits apply to the add-folder option in the **Claude & Code** step of the **Import from Claude** wizard.